**Q: Our lab deposits datasets in a few different places, and I'm trying to work out where Anthropic's Bio-Research plugin fits. What does it offer for shared research data, and what alternatives does it name?**

Look at the Data repository category. The Bio-Research plugin in the anthropics/knowledge-work-plugins repository includes the Synapse server there, and its README credits Sage Bionetworks as the provider for the category, with the description "Collaborative research data management". Three alternatives are listed in the plugin's CONNECTORS.md as other options: Zenodo, Dryad and Figshare. In plugin files the category is written `~~data repository`, a placeholder for whichever repository tool you connect. Those three are not included servers, but any MCP server in the category works.